**When resending a request yourself is justified**

The usual advice for Claude API clients is to avoid a retry loop around the SDK. Async tools, where an application marks a slow call as running and delivers its result later, provide an exception. If the loop ends after the SDK's last retry, as the sample Python loop does, the work in progress is stopped with it. Keeping that work alive justifies retrying in your own code. Catch overload and connection errors, pause, and resend, up to a limit and while calls are running. That is the application-level retry for async tool loops.